What should be reported when iteration on a Claude-powered app is finished? Not the gain on cases whose transcripts were read along the way, since improvement there is simply how the work proceeds. The figure to report is how far the test set moved relative to the point where the effort started. In eval hill-climbing, run through `/claude-api hillclimb`, that figure is the test-set delta, and it is the number that matters at the end.